Where the numbers for a product review come from depends on whether an analytics tool is hooked up. Without one, the user is asked to supply the values (by pasting a table, sharing a screenshot or describing them), plus comparison figures and background on launches, incidents or seasonality. With one, represented by the `~~product analytics` placeholder, Claude is directed to fetch the period's key metrics, figures for the previous period, the same period last year and targets, and segment breakdowns where available. Both paths are set out in the metrics-review skill of Anthropic's Product Management plugin.